Suppose a Claude Code cloud environment's setup script pulls Docker images and also runs `docker compose up`. In the next new session the images are present, but the containers are not running, and a database started by the script would be down as well. Only disk contents such as packages, images, and written files survive, because the environment cache is a filesystem snapshot. To get services going per session, use a SessionStart hook or ask Claude to start them.